**The six-step RAG pipeline in "Building with the Claude API"**

The full retrieval-augmented generation (RAG) pipeline taught in Claude Academy's "Building with the Claude API" course finds relevant text in a document and gives it to Claude as context. It has six steps:

1. Chunk the document's text into manageable pieces.
2. Generate an embedding, a list of numbers, for each chunk.
3. Store the embeddings in a vector database.
4. Embed the user's query.
5. Find the stored embeddings most similar to the query embedding.
6. Build a final prompt and send it to Claude.